# Five mistaken assumptions about vaults and skills in Claude Managed Agents

Vaults hold the credentials that agents use in Claude Managed Agents (beta), and skills supply reusable, filesystem-based expertise. The beliefs below sound plausible and are wrong.

**"A vault belongs to whoever made it."** Its scope is the API workspace. Every member with a developer role or above can create vaults, read them and attach them. What they read is metadata, since secrets are write-only.

**"Creating a credential under an existing name overwrites the old one."** The request fails with a 409 instead. Among a vault's active credentials, no two environment-variable credentials may share a `secret_name`, and no two MCP credentials may share an `mcp_server_url`. To put a new secret under the same name, update the existing credential's secret value.

**"Any credential type works in any environment."** Credentials of type `environment_variable` depend on Anthropic-managed egress, the point where the real secret replaces the opaque placeholder that the sandbox sees. A self-hosted sandbox therefore doesn't support them.

**"A skill is just a saved prompt."** Prompts are instructions at the level of one conversation, meant for one-off tasks. A skill loads on demand and spares you from repeating the same guidance across multiple conversations. A request like "summarize this file" is a prompt, while a team's standing procedure for writing summaries is material for a skill.

**"The skill limit applies to each agent separately."** The ceiling is 500 skills per session, and they are counted once across all the agents in that session. Adding agents to a session doesn't raise the number.